**Q: I'm new to Claude Managed Agents on Amazon Bedrock. How do I switch off just one memory tool, or give it different permissions from the default?**

Use a `BetaManagedAgentsMemoryToolConfigParams` entry, which is a configuration override for a single memory tool. Two of its fields do what you describe. `enabled`, an optional boolean or null, sets whether the tool is enabled and available to Claude. `permission_policy`, also optional or null, sets the permission policy for that tool. Each one overrides the `default_config` setting.

This entry disables the delete tool:

```json
{
  "name": "memory_delete",
  "enabled": false
}
```

The `name` field picks the tool that the override applies to, and each tool can have at most one entry.